Nayid Orozco, AI Solutions and Delivery Manager at Prosper Global, has advice for humanitarian organizations that want to use AI responsibly but are unsure where to begin: start small and bounded, and put data protection first rather than last. Orozco also recommends doing a privacy impact assessment for each real use case before scaling it, "because the risk lives in the use case, not in the tool."